**Routines in Claude Tag**

A routine is Claude Tag's way of running recurring work. You tell Claude once what the work is and when to run it. After that, Claude does not wait for someone to mention @Claude. It runs the work on the schedule you gave and posts the results in the channel. A Monday status digest is a typical case: one request sets it up, and the digest appears in the channel each Monday with no further prompt.